**Shared with you and organization skills in Claude (Team and Enterprise)**

The "Shared with you" section of Customize > Skills holds skills, packages of specialized knowledge and workflows for Claude, that colleagues have shared with you directly. After you enable one, you can toggle it off again at any time or delete it from your list entirely. Organization skills are installed from the directory instead. In Cowork, click "Customize" in the left sidebar (labeled "Explore" in the new look), click the "+" button, open the Skills tab, find the skill and click "Install."